**Q: We'd like to run our MCP tunnel on Kubernetes. I take it the mcp-tunnels plugin sets that up too?**

It doesn't. The mcp-tunnels plugin targets the manual-credentials, single-host, local-testing path. Its README names three cases that fall outside that scope: a hardened single-host deployment (non-root, read-only rootfs, dropped capabilities), a Kubernetes deployment, and programmatic access via Workload Identity Federation. For those, the README points to the official deployment guides, "Deploy with Docker Compose" and "Deploy with Helm". The plugin's `/create-docker-mcp-tunnel` command remains a way to test a tunnel locally on one host, while your Kubernetes rollout belongs with those guides.